An application that sends ten Messages API calls to Claude, each using a remote Model Context Protocol (MCP) server, describes that server in all ten. With the beta MCP connector, each call lists the server under `mcp_servers` and adds an `mcp_toolset` for it under `tools`. If the server is protected by OAuth, the application also runs the token handling: it gets the access token, refreshes it, and writes it into the server entry.

```json
{"type": "url", "url": "https://mcp.example.com/sse", "name": "example-mcp", "authorization_token": "YOUR_TOKEN"}
```

The field that receives the token is `authorization_token`.